**Errata for an internal cheat sheet on Claude Haiku 4.5**

Five lines in the team's cheat sheet needed correction. Each appears below with its replacement.

**Printed:** "Bedrock ID: `anthropic.claude-haiku-4-5`, all endpoints."
**Corrected:** Amazon Bedrock has two IDs for Claude Haiku 4.5. The `bedrock-runtime` endpoint takes `global.anthropic.claude-haiku-4-5-20251001-v1:0`, and `anthropic.claude-haiku-4-5` is the Bedrock ID listed separately from that endpoint.

**Printed:** "`claude-haiku-4-5` and `claude-haiku-4-5-20251001` are two different models."
**Corrected:** On the Claude API, the first is a convenience alias, a shorter name that resolves to the second. The second is the pinned snapshot, a fixed version of Claude Haiku 4.5.

**Printed:** "Cache writes: $1.25. Cache reads on Claude models: $0.10."
**Corrected:** Claude Haiku 4.5 has two prompt caching write rates per million tokens, $1.25 for a 5-minute cache write and $2 for a 1-hour cache write. Its read rate is $0.10 per million tokens. That read figure belongs to this model, and other Claude models have their own cache read prices.

**Printed:** "Published system prompt: the prompt our API integration uses."
**Corrected:** What Anthropic publishes is the system prompt that Claude Haiku 4.5 uses on claude.ai and the Claude apps. Read it in the system prompts release notes at https://platform.claude.com/docs/en/release-notes/system-prompts/overview#claude-haiku-4-5.

**Printed:** "Availability: see the launch announcement."
**Corrected:** Claude Haiku 4.5 is a legacy model, and the place to confirm how long it remains available is the Model deprecations page at https://platform.claude.com/docs/en/about-claude/model-deprecations. It covers lifecycle status and retirement commitments for all Claude models.